**Claude Cowork: folder instructions**

Folder instructions in Claude Cowork add project-specific context whenever the user selects a local folder. They live in the Customize panel in Claude desktop. Claude can also update folder instructions on its own during a session as it learns more about how the user works. They differ from global instructions, which apply to every Claude Cowork session.